Three people are building a recipe-planning app with Claude Managed Agents, and each of them edits the same TypeScript file to paste in a personal API key before running it on a laptop. The edits keep colliding in version control.

The Anthropic TypeScript SDK can find credentials by itself. Constructed with no arguments, the client resolves them from the environment: the `ANTHROPIC_API_KEY` variable, the `ANTHROPIC_AUTH_TOKEN` variable, or a profile set up with `ant auth login`.

```typescript
import Anthropic from "@anthropic-ai/sdk";

const client = new Anthropic();
```

For local development this form is preferred over hardcoding a key. Each teammate sets a variable or logs in with the `ant` CLI, and the shared file stays the same for everyone.

An explicit form also exists, intended only for cases where a specific key must be injected:

```typescript
const client = new Anthropic({ apiKey: "your-api-key" });
```